A mechanical engineering student attaches several long technical reports to a chat that has been running all week. When he sends his question, Claude returns an error about length and gives no answer.

In Claude for Education, the length limit error appears when a prompt exceeds Claude's available context window, the amount of text that Claude can take in. University-sponsored accounts have an enhanced context window that accepts hundreds of pages, but it can still be exceeded.

There are two fixes. He can shorten the prompt or attachments, for example by attaching only the report he needs at the moment. Alternatively, he can start a new conversation and ask his question there. This error is different from the warning about remaining messages, which concerns the usage limit.